**I figured `after_id` meant "later in time." On Compliance API activities it gives me older stuff. What am I misreading?**

"After" refers to position in the result order. The cursor parameter chooses the page direction, and the endpoint's sort order decides what that means in time. Activities sort newest first, so the page after your cursor holds older entries.

Chats and chat messages use the same cursor scheme: you send `after_id` or `before_id`, taking the values from `last_id` and `first_id` in the response. Their sort order is oldest first, though, so a shared paging helper should not assume that `after_id` moves in the same time direction on both endpoint families.